**I always thought disabling the Compliance API halts all logging, Anthropic access records included. True?**

Only partly. Access Transparency events, the `anthropic_access` records created when someone at Anthropic views your data, are the exception. Anthropic goes on recording them while the Compliance API is off. You lose the ability to read them during that time, since the Compliance API has to be on for that, and they become readable when you turn it back on.

The rest of your organization's activity is where the belief is correct. None of it is recorded while the Compliance API is off, and re-enabling the API doesn't bring it back. That gap is permanent.